`MCP_DISCOVERY_CACHE=1` changed meaning for Claude Code cloud sessions in version 2.1.285. When it is set in the cloud environment's variables rather than in a settings file, it reuses the tool lists of the user's connectors after a session restart. Other MCP servers are no longer cached and connect at startup.

```
MCP_DISCOVERY_CACHE=1
```